**`/bg` vs `claude --bg` in Claude Code: what's the difference?**

They differ in whether the session already exists. In the Claude Code CLI, `/bg` sends an existing session to the background:

```
/bg
```

To start a new session in the background from the outset, use the flag instead:

```
claude --bg
```

Both were described in Anthropic's May 11, 2026 announcement of agent view, a research preview that lists every session you have on one screen. Agent view shows which sessions are running, waiting on you, or done, and it opens with `claude agents` or by pressing the left arrow from any session.